**Moving a research agent from a notebook to reusable code (Claude Agent SDK, Python)**

Jupyter notebooks suit learning, while production systems need modules that can be imported. For its Claude Agent SDK research agent, the Claude Cookbook supplies one that shows the agent's activity as it runs, starts new conversations with a context reset and produces a styled HTML rendering of the final answer, all without extra code from the caller. That module is `research_agent/agent.py`, and research queries enter it through `send_query()`. Any Python script can bring the function in with a single import:

```python
from research_agent.agent import send_query
```